AWS resource control policies matter to Claude Platform's Verification Portal when they bar principals outside your AWS organization from assuming roles. A policy like that can be the reason an AWS account won't verify. It is a later check: look first at the causes that the portal shows under “Couldn’t verify access”, and when none of them applies, ask your AWS admins whether such a policy is in place.